**Troubleshooting the Anthropic Terraform Provider (Beta)**

**The plan refuses to proceed, and the provider block sets `organization_id`.** That argument ties the configuration to a single organization. Each plan checks that the credentials in use belong to it and stops if they don't. One cause to rule out is a leftover shell variable. The provider normally uses the profile, a named configuration file, that `ant auth login` saves, but an exported `ANTHROPIC_API_KEY` or `ANTHROPIC_AUTH_TOKEN` takes priority over that login. Remove whichever is set:

```bash
unset ANTHROPIC_API_KEY
unset ANTHROPIC_AUTH_TOKEN
```

**`terraform destroy` ends with an error.** Deletion protection is enabled by default, and destroy cannot complete while it is on. For a configuration with a Claude Managed Agents environment (`anthropic_beta_environment`) and agent (`anthropic_beta_agent`), put this line in each of the two resource blocks:

```hcl
deletion_protection = false
```

Run `terraform apply` first, and `terraform destroy` only after that.

**The destroy archived the agent and did not delete it.** This is the intended behavior. The two resource types are handled differently on destroy: the environment is deleted and the agent is archived.

**A plan run directly after an apply proposes changes.** A second `terraform plan` should print `No changes`. Check first whether someone edited the configuration in between. Proposed changes that nobody made point to a bug, and the place to report it is the issue tracker of the GitHub repository `anthropics/terraform-provider-anthropic`.